In a real estate research product, one helper agent asks the app to look up a listing while another is busy with a long market analysis. The lookup sits untouched for ages, because the app only starts work when the whole session reports that it is idle.

Claude Managed Agents (beta, header `managed-agents-2026-04-01`) aggregates status across a multiagent session's threads, where each agent has its own thread. The session goes `idle` only when no thread is `running`. While the analysis continues, `session.status_idle` doesn't arrive, so it can come long after the other subagent's call.

The client has no need to wait for it. The subagent's `agent.custom_tool_use` event is cross-posted to the primary thread, the session-level event stream, and the app can act on each call's outcome as soon as that event arrives. A custom tool's result is posted as `user.custom_tool_result` with `custom_tool_use_id`.